**Q: I'm paging through a long chat with the Compliance API and was planning to decode the cursor so I can build my own. Is that okay?**

Don't parse it. On the Claude Compliance API's Get chat messages endpoint (`GET /v1/compliance/apps/chats/{claude_chat_id}/messages`), the pagination cursors should be treated as opaque strings, because their format may change without notice. Pass back exactly what the most recent response gave you.

To move to the next page, send that response's `last_id` as the `after_id` query parameter. To go to the previous page, send its `first_id` as `before_id`.

```
GET /v1/compliance/apps/chats/claude_chat_abc123/messages?limit=100&after_id=<last_id>
GET /v1/compliance/apps/chats/claude_chat_abc123/messages?limit=100&before_id=<first_id>
```

Code that interprets the cursor's contents could stop working whenever the format changes.